Two pieces are in place for a veterinary scheduling app's automated jobs: the team has registered its identity provider with Anthropic and created a machine identity for the jobs to act as. Nothing yet says which of the provider's signed tokens may use that identity.

The missing piece in Claude Platform's Workload Identity Federation (WIF) is a federation rule, whose ID begins with `fdrl_`. A rule binds a federation issuer (`fdis_...`, a registered OIDC identity provider) to a service account (`svac_...`, the non-human identity that a federated token acts as). The rule carries match conditions. JWTs from the issuer that satisfy those conditions can mint tokens that act as the rule's target.

In the Python SDK, the team creates the rule with `client.organization.federation.rules.create()`, naming the provider in `issuer_id`, the conditions in `match` and the service account in `target`. The call authenticates with an `org:admin` OAuth token.